Where does the instruction for mismatched thinking blocks go when you submit many Claude requests as one batch? It goes with each request's own parameters. A mismatched block is one whose earlier conversation content changed after Claude wrote it, and every Message Batches item states its handling in `block_binding`, placed within that item's `params.thinking`:

```json
"params": {
  "thinking": {
    "type": "adaptive",
    "block_binding": {
      "prefix_mismatch_behavior": "error"
    }
  }
}
```

This beta control uses the `thinking-binding-controls-2026-08-01` header. An item that omits the value has invalid blocks dropped, though some models can let them through.